# Worked example: one MCP tunnel, two clusters, Kustomize

A platform team on Claude Enterprise wants to run the MCP tunnel stack in two Kubernetes clusters that share one certificate authority (CA). The team deploys with Kustomize, one of four supported methods alongside Helm, Argo CD, and `kubectl apply`. Had the target been a Linux host, the team would use Docker Compose. Priya, the engineer, runs the deployment commands in zsh (bash also works), and Marco, an Owner, handles claude.ai.

Priya starts with the certificate options, where the first that fits is the one to take:

| Option | Condition | CA key in the deployment? |
| --- | --- | --- |
| Your own server certificate | The CA key must stay out of the deployment | No |
| Your own CA | No setup token or no access to `api.anthropic.com` | Yes |
| Setup token | Neither of the others fits | Yes |

Sharing a CA across clusters rules out **Setup token**. Kustomize, like `kubectl apply`, then requires **Your own server certificate**. Priya therefore creates a dedicated CA and takes on issuing and renewing the certificate, and she tells Marco that no setup token is needed.

For the first cluster, Marco creates the tunnel and a connect token under **Connect tokens**, giving it a name and a lifetime under **Expires in**. He copies it during its single display and records the expiry. For the second cluster he doesn't create another tunnel. He opens the existing tunnel's page and names a new connect token for that install. Separate tokens don't divide the traffic by permission: a tunnel client connecting with either one can receive any request for the tunnel.